**Q: Looking at the Zoom plugin for Claude, it seems that nothing is marked mandatory for the meeting search tool, not even the query. Am I reading that correctly?**

You are. The `zoom-mcp` skill in the partner-built Zoom plugin lists five key parameters for the Zoom MCP tool `search_meetings`: `q`, `from`, `to`, `page_size` and `next_page_token`. It marks none of them as required, whereas each of the other three tools in its catalog has one required parameter. The skill's own example still passes a query and a date range:

```text
search_meetings
  q: "Q4 planning discussion"
  from: "2026-03-01"
  to: "2026-03-06"
```

The tool does have a permission requirement: the OAuth token needs the scope `meeting:read:search`.